**Rocket.new runs on Anthropic's Agent SDK in production, correct?**

Not as of Anthropic's case study on the company. At that time, CEO Vishal Virani's team at Rocket, the single-prompt website generator, was experimenting with the Agent SDK for future capabilities, and those plans were still in early stages. Virani did describe broad use of Anthropic's offerings: "We are using almost everything in the Anthropic system." He tied that to what Rocket wants for its users, saying, "We don't want our users to have the cognitive load of putting more and more prompts to get the result."